While testing a Rust inventory bot, Omar deliberately made a tool return data in the wrong shape. He expected his library to complain, since the tool had published a description of its output, but the bad result passed through silently.

That is how `rmcp`, the Rust SDK for the Model Context Protocol (MCP), behaves: it does not validate tool results against a tool's `outputSchema`. The MCP specification asks clients to do the check, so the Rust MCP client tutorial (`rmcp` 3.4, `jsonschema` 0.59) adds it. After listing tools into `rmcp_tools`, it compiles one `jsonschema::Validator` per tool that declares a schema:

```rust
for tool in &rmcp_tools {
    let Some(schema) = &tool.output_schema else {
        continue;
    };
    let schema = Value::Object(schema.as_ref().clone());
    let validator = Validator::new(&schema).with_context(|| {
        format!("Failed to compile output schema of tool {}", tool.name)
    })?;
    self.output_schemas.insert(tool.name.to_string(), validator);
}
```

Omar then checks each successful result's structured content against the stored validator.